A platform administrator maintains an outbound proxy that drops any header not on its allow list. Her team is about to generate Verification Portal links for end customers from Claude Platform on AWS, and she asks which Anthropic-specific headers the call may carry.

The call is Create Enrollment URL, `POST /v1/user_profiles/{user_profile_id}/enrollment_url`, in the beta User Profiles API. It accepts three headers, and each of them is optional:

- `anthropic-version`, a string, for example `2026-10-21`
- `anthropic-beta`, an array of `AnthropicBeta` values
- `anthropic-workspace-id`, a string

She adds those three names to the list. Authentication comes on top of them: the example request for Claude Platform on AWS is signed with SigV4, sends `x-amz-security-token`, and also sets `anthropic-version` and `anthropic-workspace-id`. Teams on the Claude API create an action URL rather than an enrollment URL.